Picking up where an earlier run left off, with its files still in place, requires telling the Claude API which sandbox to use; otherwise the code execution tool starts a new one for each request. Whenever Claude runs code, the response supplies the sandbox's `id` along with an `expires_at` timestamp. After expiry the sandbox can't be restored, and you must resend the request without the ID to get a fresh one. Both the response object holding these fields and the top-level request parameter that accepts the ID are called `container`.